**Q: `modelOverrides` stopped having any effect in Claude Code after I added `availableModels` to our top managed source. We use `"merge"`. Are the two related?**

They are. Under `managedSourcesBehavior: "merge"` (Claude Code v2.1.242 or later), `modelOverrides` pairs with `availableModels`. Claude Code normally takes `modelOverrides` from the highest source that sets it. The exception is when a source ranked higher than that one sets `availableModels` without also setting `modelOverrides`. In that case, Claude Code ignores `modelOverrides` from every source.

Your setup matches the exception if the top source now has `availableModels` while the overrides sit only in a lower source. Setting `modelOverrides` in that top source alongside `availableModels` removes the condition, and that source's value is then used.